# Worked example: restoring GitHub access for Claude Code cloud sessions under the unified HIPAA configuration

A Claude Enterprise organization has applied the unified HIPAA configuration, the setting for organizations that have a Business Associate Agreement (BAA) with Anthropic, and an Owner has turned on cloud sessions. Two developers then get different results with GitHub.

Priya connected her github.com account before the configuration was applied. Her cloud sessions and cloud scheduled tasks can still clone and fetch with it. They can push as well, provided the repository is non-public, belongs to one of the organization's linked GitHub accounts, and is accessible to the Claude GitHub App.

Marco joined afterward and can't connect a github.com account, because applying the configuration turned off the built-in GitHub integration at **Organization settings > Connectors**. His team also wants sessions to push to a GitHub organization that hasn't been linked.

Before changing anything, the administrator reviews the company's network policy with an Owner. GitHub, like network access, can open an outbound path from cloud sessions, and data that leaves through either one falls outside the BAA. The policy allows GitHub, so the work proceeds in order:

1. They turn GitHub back on under **Connectors** and accept the notice, so Marco can connect his account.
2. They confirm that the Claude GitHub App is installed on the GitHub organization and has access to each repository that sessions will push to.
3. With GitHub still on under **Connectors**, a person who is an owner of that GitHub organization links it at **Organization settings > Git providers**.